Hardcoding an Anthropic API key in a Java program is both unnecessary and advised against. A developer working locally on Claude Managed Agents (beta) can set `ANTHROPIC_API_KEY`, set `ANTHROPIC_AUTH_TOKEN`, or rely on an `ant auth login` profile from the Anthropic CLI. Any of these is picked up by the default client setup of the Anthropic Java SDK, which is also the preferred choice for local development:

```java
var client = AnthropicOkHttpClient.fromEnv();
```

The class behind that line is `com.anthropic.client.okhttp.AnthropicOkHttpClient`.